A bookkeeper in a hurry is adding three wallets to Tres Finance that he is certain are brand new, and he wonders whether Claude could leave out the lookup for wallets that already exist.

The tres-wallets-upload skill in the TRES Finance plugin for Claude Code tells Claude not to take that shortcut. It calls itself "a strict sequential checklist" and instructs Claude to follow every step in the exact order written, without skipping, merging or reordering any, and to verify that the current step is fully complete before moving on. Three steps that involve API calls are named as mandatory: the schema fetch, the existing-wallet check and the batch mutation. The skill says never to skip them to save time or because results seem obvious. If Claude catches itself about to skip a step, it is told to stop and execute that step first.